Before her team writes any code, a technical lead at a logistics startup is sketching on a whiteboard how their dispatch assistant should work. It will call Claude on Amazon Bedrock with tools, which are functions that Claude can ask the application to run, and she can't predict how many calls a question will take.

A conversation loop driven by the stop reason fits. The stop reason is the value on each response that says why Claude stopped generating. Every pass through the loop does the following:

1. It sends the current messages to Claude.
2. It adds Claude's response to the message history.
3. It checks whether the stop reason is `"tool_use"`.
4. If it is, the loop runs the tools and adds the results to the conversation, then starts again.
5. For any other stop reason, such as `"end_turn"` or `"max_tokens"`, the loop exits.